**Does a late tool result need company in its message, or can I send it alone?**

Look at Claude's last response. With async tools on the Claude Messages API, a late result is a `tool_result` block sent for a call that you earlier answered with `status: "running"`.

If the last response contained tool calls, including a `wait` call, put the late result in the `user` message that answers those calls. If the last response ended the turn, with a `stop_reason` of `end_turn`, the late result can make up the entire `user` message, with no text beside it. The exception is an empty response, after which that option doesn't apply. A response that has a server tool call or an MCP connector call still lacking a result is a separate case with its own handling.